Luca is a freelance DevOps consultant wrapping up a client project. He wants to retire the client's deployment bot identity straight from the terminal, without writing a program.

A single curl command to Archive Service Account, in the Claude API's beta organization endpoints, does it. The bot's identity is a service account, and the request is a POST with an empty body:

```bash
curl https://api.anthropic.com/v1/organizations/service_accounts/$SERVICE_ACCOUNT_ID/archive \
    -X POST \
    -H 'Content-Length: 0' \
    -H 'anthropic-version: 2026-10-21' \
    -H "Authorization: Bearer $ANTHROPIC_API_KEY"
```

Luca sets `SERVICE_ACCOUNT_ID` to the ID of the account to archive. Despite its name, the variable `ANTHROPIC_API_KEY` must hold an OAuth access token with the `org:admin` scope, obtained from `ant auth login --scope org:admin` or a workload identity federation rule. Admin API keys are not accepted. If a live (non-archived) federation rule still targets the account, the command gets HTTP 400.